**Q: I came across something called Orion in the Claude marketplace. What is it, and who makes it?**

Orion by Gravity is a plugin listed in the Claude marketplace at claude.com/marketplace/plugins/orion. As the name indicates, Gravity is the company behind it. The listing sums up its purpose in one line: "Get insights from your autonomous AI analyst." In other words, Orion is presented as an AI analyst that works on its own, and the plugin is a way to get its insights.

The page carries an "Add to Claude" button, so the plugin can be added to Claude from there. The listing also names the tools that the plugin provides, including `ask_orion`, `get_metric_insights` and `list_recommendations`.